Approve Connector Request, a beta Admin API endpoint for Claude Enterprise organizations, is accepted while the Connector Request's status is `pending` or `approved`. If the status is already `approved` and the organization still has the Connector, the call enables nothing. Its only effect in that case is to remove any Connector Request Block, the setting that prevents members from asking for the connector.